Chats and sessions is a setting on each Claude Enterprise tag (a category for reporting spend, like `cost_code`) that decides whether the tag can go on chats and sessions. It's off by default. An Owner opens the tag's Tag settings and selects "Optional" to allow the tag there. Selecting "Required" instead makes users set a value on new chats and sessions, and the tag must be set to "Predefined values only," meaning users choose from the Owner's list.